The operations lead at a theater wants a script that sets up a named group for the lighting crew inside the production's Zoom chat channel, edits it as plans change, and clears it away when the show closes.

The Zoom Team Chat API has channel mention groups, which are groups that belong to a channel. The Team Chat reference in the Zoom plugin (anthropics/knowledge-work-plugins) lists the calls:

```
GET    /chat/channels/{channelId}/mention_group
POST   /chat/channels/{channelId}/mention_group
PATCH  /chat/channels/{channelId}/mention_group/{mentionGroupId}
DELETE /chat/channels/{channelId}/mention_group/{mentionGroupId}
```

On the shorter path, GET lists the channel's mention groups (`getChannelMentionGroup`) and POST creates one (`createChannelMentionGroup`). Acting on a single group requires its `mentionGroupId` in the path: PATCH updates the group's information (`updateChannelMentionGroup`), and DELETE removes the group (`deleteAChannelMentionGroup`). The script would use POST at the start of the run and DELETE at the end.